**Why did my memory listing stop sorting, and why does `depth` now fail?**

*I call the Managed Agents list-memories endpoint with `order_by`, a `depth` of 2, and a partial path as the prefix. With the `agent-memory-2026-07-22` beta header it acts differently.*

That header changes the rules for `GET /v1/memory_stores/{memory_store_id}/memories` in Claude Managed Agents in three ways:

- **Ordering:** results arrive in a stable order defined by the server, and both `order_by` and `order` are ignored.
- **Depth:** `depth` can be `0`, `1`, or left out. Any other value, including your 2, returns a `400` error.
- **Prefix:** `path_prefix` has to end with `/`, and it matches whole path segments instead of a substring.

Drop the sort parameters, fix `depth`, and end the prefix at a segment boundary.